**How does my spiffe-helper sidecar reach the SWA Agent on the node, in a way that survives agent restarts?**

Give the sidecar a `hostPath` volume for the directory `/tmp/swa-agent/public`, mounted at that same path. This applies to the Kubernetes setup in which Idira Secure Workload Access (SWA) workloads call the Claude API through Workload Identity Federation, with spiffe-helper fetching the SWA token.

The agent's socket lives inside that directory, and spiffe-helper's `helper.conf` refers to it like this:

```text
agent_address = "/tmp/swa-agent/public/api.sock"
```

Mount the directory, not the `api.sock` file. The directory mount keeps working when the SWA Agent restarts, which is the reason to choose it over mounting the socket file.